**Request ID header for refused calls: same name on both Claude endpoints?**

No. With Claude Platform OAuth linked billing (beta), where requests are billed to a customer's linked organization, refusal details vary by endpoint:

| Endpoint | Error code | Request ID header |
| --- | --- | --- |
| `/v1/messages` | `error.details.error_code` | `request-id` |
| `/v1/chat/completions` | Not sent | `x-request-id` |

One exception applies: a `401` for an access token uses the `/v1/messages` form and the `request-id` header on either endpoint. Whichever one you call, record the request ID and the entire `error.message` for each refused request. The request ID is what you send to Anthropic support when a refusal has no cause that you can find.